**Q: I thought a system message always got obeyed wherever it sat. So why does Claude Opus 5.6 sometimes skip one that comes directly after tool output?**

Position can matter. When a system message follows tool results in a Claude API conversation, Claude Opus 5.6 may ignore it.

The recommended fix is to open that system message with an introductory line and put the instruction after it. Anthropic's system messages guide covers the pattern.

Don't work around the problem by moving the instruction into the system prompt of a conversation that is already running. Editing the system prompt mid-conversation can fail the prefix check and return a 400 error, so in an ongoing conversation the instructions belong in a new message.